**Two ways a customer-managed key can stop working on Claude Platform**

A customer-managed key (CMEK) is an encryption key that you hold in AWS KMS, Google Cloud KMS or Azure Key Vault and attach to a Claude Platform workspace, so that Anthropic encrypts your data with it. One route to CMEK access is Enterprise Frontier Safeguards, which is in beta. A workspace can lose the use of its key through either of two events.

The first event is that the key is revoked or disabled. The second is that the key management service can't be reached. Both have the same timing for traffic: requests can go on succeeding for as long as an hour, and then requests to the workspace fail. For revocation or disabling, this sequence applies once the key has taken effect on the workspace.

The events differ in what brings decryption back. After a revocation or disabling, Anthropic is unable to decrypt anything the key protects until you re-enable the key or give Anthropic its access back. During a service outage, the stored data stays as it was, yet once the key stops working Anthropic can't decrypt protected data until the service answers again.

Notification differs too. Revoking or disabling the key usually produces an email from Anthropic to the members of your organization who can manage encryption keys; on Claude Platform on AWS and Claude Models on Google Cloud (Anthropic managed), it usually goes to whoever completed setup. An unreachable key management service produces no notification to anyone, and the remedy is to restore access to that service.